An engineering manager runs a team where people use different AI tools: some write code in Cursor, one prefers Windsurf, a few use Claude, and a contractor works in Gemini. He wants all of them to reach the company's incident records without setting up a different bridge for each tool. The Rootly MCP server fits this, because it serves MCP clients in general. An MCP client is an application that connects to MCP servers to use their tools. According to the Rootly listing in the Claude marketplace, the server gives "MCP clients (Claude, Cursor, Windsurf, Gemini, and others)" access to the Rootly incident management platform. Each person connects their own client to the same server.